**Q: My team runs Claude Code through Amazon Bedrock. Did I hear right that Code Mode works there now?**

Yes. Anthropic's claude.com changelog announced on November 23, 2026 that Code Mode, an experimental Claude Code feature, had become available on cloud providers. The entry names four of them: Amazon Bedrock, Google Cloud's Agent Platform, Microsoft Foundry, and Claude Platform on AWS. The announcement covers Claude Code terminal sessions on those providers. With Code Mode on, Claude combines related tool calls into a single piece of JavaScript. Because the feature is experimental, it stays off on Bedrock and the other three providers until you turn it on yourself.